Archiving a Slack channel deletes none of the data Claude Tag stores on Anthropic's side. Claude doesn't respond while the channel is archived, and unarchiving it picks its memory, routines, and sessions back up. If the organization has a retention period for sessions, such as **Retention period for Claude Tag sessions** on the Enterprise plan, the channel's sessions can still be deleted once they've been inactive for longer than the period.